Members who joined an organization first come first when the Claude Compliance API lists that organization's users, and the most recent joiners come last. The sort key is the date each person joined the organization, in ascending order. This ordering applies to the `data` array returned by the List organization users endpoint, `GET /v1/compliance/organizations/{org_uuid}/users`, which covers current members.